**Asking for work by voice and getting a report**

A user can ask for something aloud, have it done, and get a report back, all within a continuing voice conversation. Claude Code on web and desktop works this way in its voice feature, which is in beta: it acts on the user's requests, reports back on them, and keeps the exchange going. Such a conversation starts when the user selects Talk to Claude in a session.